`client.beta.agents.retrieve` in the Python SDK lets you check whether a pause has finished on a self-hosted Claude Managed Agents server, and `client.beta.sessions.list` shows the agent's sessions. Rerun this code until the agent's `status.type` is `paused`:

```python
client = Anthropic()

agent = client.beta.agents.retrieve("agent_local_011CYm1BLqPXpQRk5khsSXrs")
print(agent.to_dict().get("status"))

for session in client.beta.sessions.list(agent_id=agent.id, include_archived=True):
    print(session.id, session.environment_id, session.status)
```

The list is complete only for an administrator.